**Which namespace each short name comes from in a C# tool runner file**

Code for the Claude C# SDK's beta tool runner, which automates tool execution, draws on two namespaces for the types shown here. Request parameters and the tool's input schema come from `Anthropic.Models.Beta.Messages`, whereas the type behind `Model.ClaudeOpus5_6` comes from `Anthropic.Models.Messages`. Three alias directives bind those types to the short names `MessageCreateParams`, `InputSchema` and `Model`, so the rest of the file can write them unqualified.

```csharp
using MessageCreateParams = Anthropic.Models.Beta.Messages.MessageCreateParams;
using InputSchema = Anthropic.Models.Beta.Messages.InputSchema;
using Model = Anthropic.Models.Messages.Model;
```